# Notes for a vendor's support team: guiding customers who apply from your link

A vendor that builds a product on Claude may ask customers to apply to Anthropic for zero data retention or Enterprise Frontier Safeguards (EFS, in beta). The customer applies in the Verification Portal, Anthropic's site for applying to programs, through a link that the vendor provides.

**What the customer does with the link.** The sequence has four parts. The customer's Organization Admin signs in to the company's Claude organization, clicks **Link profile** to connect it to their user profile with you, opens **Enterprise Frontier Safeguards** from the programs offered, and follows the application prompts.

**How many applications.** A customer submits a single application for the whole company, however many Claude organizations it has. A customer without any organization creates one after opening the link and selects **Company or organization**.

**What falls to you after approval.** Neither outcome is in effect until you act.

- *Data retention exemption.* This lets Covered Models, which require data retention, run under your Legacy zero data retention (Legacy ZDR). It applies only if you have Legacy ZDR and have completed your own steps with Anthropic. The customer tells you that it's approved, and the exemption starts once you move its requests. Expect the customer to ask when that's done.
- *EFS.* If your product supports it, the customer asks you how to set up its bucket and key, which it holds itself. You connect them and turn EFS on in your product.

**A mistake to head off.** Customers shouldn't add cloud resources in the Claude Console for requests that pass through your product. Send them your bucket and key instructions instead.